**Our review checklist asks for the release status of every feature we depend on. For Claude Models on Google Cloud (Anthropic managed), what do I write for parallel tool use?**

The status depends on which API you call. Parallel tool use lets Claude request multiple tools in a single response. On Claude Models on Google Cloud (Anthropic managed), it is available for all models through the Messages API and in beta for all models through Managed Agents. The same two statuses hold on the Claude API and on Claude Platform on AWS.

| API | Status | Models |
| --- | --- | --- |
| Messages API | Available | All models |
| Managed Agents | Beta | All models |

The controls differ as well. The Messages API has it on by default and lets you disable it with `disable_parallel_tool_use: true` inside `tool_choice`, while Managed Agents keeps it always on.